After someone attests that a Security posture control has Failed, an alert can prompt someone to follow up on that control. The Compliance API Activity Feed records the attestation, and a SIEM (security information and event management) system that stores the feed can alert on it:

```sql
type == "org_security_control_attestation_updated"
AND status == "control_failed"
AND actor.type != "system_actor"
```

The third line filters out automatic changes, which carry the status forward unchanged. The second line holds the value that identifies a Failed attestation: `control_failed`.